**Q: Deep into a long Claude Code session, Claude stopped following a rule I gave in my first message. Why would it drop that?**

Compaction is a likely cause. Claude Code manages context automatically: as the conversation approaches the auto-compact window, it compacts the conversation into a summary. That summary keeps your requests and key code snippets, but detailed instructions from early in the conversation may be lost.

Any rule that has to last belongs in CLAUDE.md, the markdown file for project-specific instructions that Claude should know in every session. You can also influence what the summary preserves, either with a "Compact Instructions" section in CLAUDE.md or by running `/compact` with a focus.